**The same compile error keeps showing up across lots of ported files. Under the Claude Code Migration Kit, should the fixers just patch each one?**

No. The survey build prompt, `prompts/05-survey-build.md`, says a recurring error pattern is "a rulebook indictment, not N hand-fixes." The repeated error is treated as evidence against a rule in the migration's rulebook rather than as many separate bugs. Claude is told to do two things in response. It queues the rulebook amendment for you, the human running the migration, and it proposes regenerating the module slice that the rule touched.